The builder pattern is how the Anthropic Java SDK creates requests to the Claude API. A chain opens with `builder()` on the parameters class, sets each value through its own method call, and closes with `build()`, which yields the finished object:

```java
MessageCreateParams params = MessageCreateParams.builder()
    .maxTokens(1024L)
    .addUserMessage("Hello, Claude")
    .model(Model.CLAUDE_OPUS_5_6)
    .build();
```

Alongside this style of request construction, the SDK supports two modes of operation: synchronous and asynchronous.